# Approval criteria: requests to run Claude Fable 5.2 above `high` effort

Teams sometimes ask to raise a Claude Fable 5.2 workload to `xhigh` or `max`. Effort is the setting that determines how much the model thinks, how many tool calls it makes, how long turns run, and how many tokens it consumes. A reviewer can ask the following before agreeing.

**1. Was `high` measured first?** Calibration begins at `high`, the Claude API default for Claude Fable 5.2, with results checked against the team's own evals. Most of the capability gain has already arrived at that level. Beyond it, improvements are uneven and vary with the task.

**2. Was `medium` tried?** Moving from `medium` to `high` costs extra tokens and time, so any workload whose evals hold at `medium` should drop there.

**3. For `xhigh`: where is the measured gain?** This level is intended for the hardest long-running coding and agentic work, and only where the team has observed an improvement. On Anthropic's internal coding evaluations, Claude Fable 5.2 at `xhigh` scored slightly better and spent many more tokens.

**4. For `max`: do time and tokens matter?** If they do, decline. Turns at `max` are slow and consume many more tokens than `xhigh`. The level exists for measuring the model's ceiling and for the rare task where neither time nor tokens are a constraint. Open-ended problems, such as scientific discovery and mathematics, are its most reasonable use.

**Sample rulings.** A multi-hour refactoring agent whose evals improved at `xhigh` is approved. A ticket-labeling job that asks for `max` "to be safe" is declined and asked to test downward from `high`. A single `max` run to learn the best attainable score on an eval set is approved.